**How do I hook Linear or Notion up to Claude Code? Do I need an API key?**

For these hosted services you sign in through your browser. Sentry, Linear, and Notion run their MCP servers behind OAuth. MCP (Model Context Protocol) servers give Claude Code tools beyond its built-in set, and connecting an OAuth-protected one takes two moves: register the server's URL with Claude Code, then complete a browser sign-in.

With Sentry, registration looks like this:

```bash
claude mcp add --transport http sentry https://mcp.sentry.dev/mcp
```

For Linear, Notion, or another service, swap in that service's URL and pick a name of your own. The URL is listed in the Anthropic Directory or in the service's own documentation.